Working on a Linux workstation, backend developer Ines has the C# weather server from the Model Context Protocol (MCP) tutorial compiling cleanly. So far she has started it by hand in a terminal, and Claude for Desktop has no idea it exists.

Registering it means adding an entry to `claude_desktop_config.json`, which lives at `~/.config/Claude/` on Linux and `~/Library/Application Support/Claude/` on macOS. Both systems use the same JSON:

```json
{
  "mcpServers": {
    "weather": {
      "command": "dotnet",
      "args": ["run", "--project", "/ABSOLUTE/PATH/TO/PROJECT", "--no-build"]
    }
  }
}
```

The placeholder `/ABSOLUTE/PATH/TO/PROJECT` is replaced with the absolute path of the project, so Ines writes something like `/home/ines/weather` rather than a relative folder name. The command is `dotnet`, and the arguments are `run`, `--project`, that path and `--no-build`, in that order. After saving the file, she restarts Claude for Desktop.